# Worked Example: Looking for Leads with Ploy in Claude

Consider a marketer who uses Ploy, the AI marketing platform available as a Claude marketplace plugin, and who wants new leads from the company website. The scenario is illustrative, while the capabilities come from Ploy's marketplace listing.

**Finding the leads.** The listing says users can find new leads by reviewing identified visitors and form submissions. The marketer opens a Claude conversation and starts a task for that review. The plugin's tool list includes `ploy_visitors` and `ploy_form_submissions`, whose names correspond to those two subjects.

**Acting on them.** Next, the marketer asks for a marketing workflow. Ploy is described as running such workflows with a user's connected tools and business data.

**Steering the work.** While the task runs, the marketer checks its progress and gives Ploy feedback without leaving the conversation.

**Publishing.** Once results are available, the marketer reviews them. Site updates or growth workflows are published when the marketer is ready. Four of Ploy's tools have names that refer to sites:

```
ploy_sites
ploy_site_status
ploy_site_publish
ploy_site_publish_status
```

The plugin also lists `ploy_artifact`, `ploy_artifacts`, `ploy_document`, `ploy_documents` and `ploydb_column`, among other tools.

**Getting help.** The listing names these tools without explaining them. For more information it points to Ploy's documentation at https://docs.ploy.ai/, and the support address is support@ploy.ai.